**Do I have to read a file into memory and base64 it before uploading it for a Managed Agents session in Go?**

You don't. Open the file and pass the handle. The Anthropic Go SDK's beta upload method, `client.Beta.Files.Upload`, accepts an opened file in the `File` field of `anthropic.BetaFileUploadParams`:

```go
csvFile, err := os.Open("data.csv")
if err != nil {
    panic(err)
}
defer csvFile.Close()

file, err := client.Beta.Files.Upload(ctx, anthropic.BetaFileUploadParams{
    File: csvFile,
})
if err != nil {
    panic(err)
}
fmt.Printf("File ID: %s\n", file.ID)
```

Hold on to `file.ID`, because it identifies the upload. It's the value you supply as `FileID` when you mount the file in a Claude Managed Agents session through the `Resources` field of `client.Beta.Sessions.New`.